**Secret rotation and the dual-secret check**

Rotation swaps an organization's Inference hooks signing secret in an immediate cutover. Even so, requests signed with the previous secret can keep arriving for about a minute, along with any that were already in flight. The AI security server, the HTTPS service that returns verdicts for a Claude Enterprise organization, should accept a signature from either secret during the switchover. With a Python function `verify(secret, headers, body)` that returns `True` for a valid signature, the check becomes:

```python
accepted = verify(new_secret, headers, body) or verify(previous_secret, headers, body)
```